An over-conservative code-review prompt can leave a recognizable pattern on Claude Opus 4.8. The model investigates as deeply as before but converts fewer of those investigations into reported findings, especially for lower-severity bugs. In eval terms, precision (the share of reports that are real bugs) typically rises, while measured recall (the share of real bugs that are reported) can fall, even though the underlying bug-finding ability has improved.